**Removing the time limit on dangerous `rm` prompts in Claude Code**

You might want the `bypassPermissions` terminal prompt for a critical-path removal like `rm -rf ~` to wait with no time limit, or want the VS Code chat panel to ask you in that mode. Or in `auto` mode you might want the classifier, the model that reviews actions, to decide these removals across the terminal, the VS Code chat panel, `-p` runs, and Agent SDK sessions. One variable produces all of this: `CLAUDE_CODE_DISABLE_DANGEROUS_RM_TIMEOUT` with the value `1`. Put it in the launching environment, for instance your shell or the Agent SDK's `env` option, and keep it out of Claude Code settings files.